On macOS and Linux, users on Pro and Max plans can get charts drawn in the terminal in Claude Code 2.1.330. The same holds for Team and Enterprise plans, provided they are eligible. Anthropic stated these availability conditions on November 20, 2026, and they cover both the charts and the built-in Claude Code mod that draws them, easel.